frontmatter-reference.md and plugin-features-reference.md are two reference files in the plugin-dev command-development skill for Claude Code slash commands. The first gives the complete YAML frontmatter field specifications: descriptions with types and defaults, when to use each field, examples and best practices, validation and common errors. The second covers plugin command discovery and organization, usage of the `${CLAUDE_PLUGIN_ROOT}` environment variable, plugin command patterns (configuration, template, multi-script), integration with plugin agents, skills and hooks, and validation patterns and error handling.